**Changing how a Plugin is installed for everyone or for one group**

An administrator in a Claude Enterprise organization may want an organization-owned Plugin to be required across the whole organization, or to hold a different installation setting for one RBAC Group. Both jobs go through the same Plugins API call: a POST to `/v1/organizations/plugins/{plugin_id}/installation_settings/{target}`, named Set Plugin Installation Setting. It works for setting a value and for changing one. Organizations with HIPAA readiness enabled, and Claude Console organizations, have no access to the Plugins API.